The `created_at` timestamp is the one sort key for lists in the Claude Tag API, and the direction is always newest first. Java and PHP spell the field `createdAt`, while C# and Go spell it `CreatedAt`. The ordering applies to every list, and the API has no other order to request. The Claude Tag API, which manages Claude Tag in Slack, is a beta limited to Claude Enterprise organizations.